# Upgrade note: switching `fallbacks` from a list to `"default"`

Teams that began with an explicit model list often want the shorter `"default"` value. Server-side fallback, the beta feature in which the API retries a refused request on another model, takes either form in its `fallbacks` field, but the beta version matters.

**Change the beta first.** Sending `"default"` together with `server-side-fallback-2026-06-01` fails with a 400 `invalid_request_error`:

```text
fallbacks: Input should be a valid array
```

Move to `server-side-fallback-2026-07-01`, or keep using a list. The same message appears for any string other than `"default"`, so check the spelling too.

**Don't drop the beta while editing.** A request that carries no accepted `server-side-fallback` beta gets a different 400:

```text
fallbacks: Extra inputs are not permitted
```

That message has a second possible cause: the platform doesn't take the field, in which case client-side fallback is the replacement. The beta is offered on the Claude API and on Claude Models on Google Cloud (Anthropic managed).

**Confirm the model.** The supported IDs are `claude-opus-5`, `claude-opus-5-5`, `claude-opus-5-6`, `claude-sonnet-5-5`, `claude-sonnet-5-6`, `claude-fable-5`, `claude-fable-5-1`, `claude-fable-5-2`, `claude-mythos-5-1` and `claude-mythos-5-2`.

**Watch for refusals after the switch.** Under `"default"`, a refusal's category might have no recommended model that you can access, and the response stays a refusal. When the requested model has permitted fallback models, try naming them in `fallbacks` again. Excluded categories are a separate case: server-side fallback never retries them.